Lower output quality after a move to Claude Fable 5 can come from instructions written for an earlier model. Guidance that suited prior models frequently prescribes more than Claude Fable 5 needs. If the model does better by default than it does under an old instruction, that instruction is a candidate for deletion. This cleanup is the scaffolding change known as refactoring existing prompts and skills.